For a parking-permit portal, a developer cobbled together two small helper programs: one prints what his agent is doing, and the other posts a note to it when it drifts off course. Juggling them by hand is clumsy, and neither handles tool calls that are waiting for a human decision.

A single command in the `ant` CLI (version 1.32.0 or later) covers all of this for a Claude Managed Agents session:

```bash
ant beta:sessions connect sesn_011CZkZAtmR3yMPDzynEDxu7
```

On the watching side, it loads the session's transcript and keeps following it live while the agent works. On the acting side, he can send the agent a message, interrupt it, or allow or deny a tool call that is pending approval. The session must already exist in his workspace, since the command attaches to one.